**I'm new to plugins. Since the Booking.com one is listed on claude.com, Anthropic has verified that its tools work properly and will stay the same, hasn't it?**

No. The Booking.com plugin listing on claude.com says the opposite. Its warning reads: "Only use plugins from developers you trust. Anthropic does not control which tools developers make available and cannot verify that they will work as intended or that they won’t change."

That statement has three parts. The developer, not Anthropic, decides which tools are offered. Anthropic cannot confirm that those tools behave as intended. It also cannot confirm that they will stay as they are. Before selecting "Add to Claude" for this accommodation search plugin, you are asked to decide whether you trust its developer.